# npm lockfiles in the Claude plugin directory

A plugin from an organization with Verified status can run npm packages, and the Claude plugin directory examines the lockfile that pins them.

When a hook, a skill's `` !`…` `` line, or a script runs or installs an npm package, the author creates that lockfile in the root of the plugin folder:

```bash
npm install --save-exact --save-prod <package>@1.2.3
```

The author commits `package.json` and `package-lock.json`, takes out any install command, and invokes the package as `npx -y <package>@1.2.3`. A tool that belongs to the user's own project is handled differently and runs as `npx --no-install <tool>`.

A lockfile helps only if the directory can check it. A Git source, `overrides`, `workspaces`, a second lockfile, or an `.npmrc` can prevent that, for a server's lockfile as well, and the finding is **Installs code in a way the directory can’t check**. The remedy is to follow the directory's lockfile rules. The same title appears for a text file the directory can't read, which must be removed or saved as UTF-8 under 4 MiB.

A server that uses the lockfile form, npm or Python, also keeps certain variables out of its `env`: `PATH`, and names beginning with `NODE_`, `NPM_CONFIG_`, `BUN_`, `UV_`, or `PYTHON`.

Even a correct lockfile brings a reviewer in. Claude Code installs the locked packages when a user installs the plugin, so `package.json` beside `package-lock.json`, `npm-shrinkwrap.json`, `bun.lock`, or `bun.lockb` in the root is held as **Dependencies install from a lockfile**.

The alternative is to bundle the package's code in the plugin, which ends the launcher or install finding. It doesn't rule out a hold, because the bundled file faces the same checks as every other file, including the 256 KiB limit on files other than images and fonts.